**Limiting Claude in Slack to certain roles**

An Enterprise organization can make Slack access to Claude depend on each member's role. Under this restriction, every person must connect a Claude account belonging to the organization and hold a role that includes the **Claude Tag in Slack** capability. An Owner enables this by turning on the Enterprise plan's Claude Tag access toggle, which is named **Restrict to roles with Claude Tag access** and appears under **Access** on the **Advanced** tab of **Claude's access > Channels > Slack**.